The `Authorization` header carries the credential in a request to List Academy Enrollments (`GET /v1/organizations/academy/enrollments`), a beta endpoint of the Claude API. Its value is the word `Bearer` followed by the key:

```bash
curl https://api.anthropic.com/v1/organizations/academy/enrollments \
    -H 'anthropic-version: 2026-10-21' \
    -H "Authorization: Bearer $ANTHROPIC_API_KEY"
```

The key in `$ANTHROPIC_API_KEY` must be an Admin API key with the `read:academy` scope, which is the credential that the endpoint accepts. The endpoint serves Claude Enterprise organizations only and excludes Claude Platform (Claude Console) organizations and organizations with HIPAA readiness enabled.